**How do I stop our prepaid-billing organization from sharing Claude Code sessions through the Development Partner Program?**

You need to be an admin who is authorized by your organization to enter into agreements. Then, in the Claude Console:

1. Go to the Data privacy page. If a Data controls page opens instead, scroll down.
2. Find "Join our Development Partner Program to help improve Claude."
3. Click "Leave."
4. Confirm by clicking "Leave Development Partner Program."

You can do this at any time, but two things follow. Data your organization shared previously is retained for up to two years, and after leaving you can't rejoin from the Claude Console.